Screenwriters drafting a heist thriller ask a script assistant how the hacker character breaks in, and the scene sometimes stops mid-paragraph. The assistant uses Claude Fable 5.1 and Claude Fable 5, and it's about to ship on several clouds.

One cause of a cut-off scene is a classifier refusal, in which a safety check ends a Messages API response before any output or partway through. The sign is `stop_reason`, checked here in Python on the parsed JSON response:

```python
if body["stop_reason"] == "refusal":
    print(body["stop_details"]["category"])  # can be None
```

Claude Fable 5.1 and Claude Fable 5 are listed for these refusals on Amazon Bedrock, Amazon Bedrock (bedrock-runtime), Claude Platform on AWS, Claude Models on Google Cloud and Microsoft Foundry (hosted on Anthropic). Only Microsoft Foundry (hosted on Azure) leaves them off its list. The check belongs in each of those other deployments. A refusal partway through is billed.